Members who are given a usage quota for Claude Enterprise start working to raise the number rather than to do the work well. Requiring a certain count of chats per active member would be one such quota. To avoid this effect, admins leave the adoption figures in Claude Enterprise analytics unmanaged as targets and treat them as diagnostics, numbers that indicate where to investigate.